**Design note: what an app's return page should say after Linked billing approval**

The return page is where a customer's browser lands after leaving Claude's approval page for Linked billing, the beta Claude Platform OAuth feature that lets a customer's Claude organization pay for an app's usage. It needs a success state and a failure state.

**Success.** Clicking **Link and authorize** sends the browser directly back to the app, and Claude shows no confirmation screen in between. If the return page stays silent, the person gets no on-screen sign that linking worked, so say it plainly. It also helps to mention the email: Anthropic writes to the organization's Admin and Billing members when the connection is made, and again if they unlink the app or if spend hits 80 percent of the app's spend cap.

Avoid statements such as "no limit set". On the **Set a monthly spend limit** screen the amount field is initially empty, and the person either types whole US dollars or chooses **Continue without a limit** and confirms. Skipping saves no new cap, yet a cap saved earlier for the app keeps applying, and otherwise the customer's default cap does. Apps that aren't live yet follow other rules.

**Failure.** The app receives `access_denied` in more than one situation. The person may have clicked **Cancel**, in which case no connection exists. Or the page had no organization to offer, because the person isn't an Admin or Billing member of any organization eligible to link, and they went back. Other causes exist as well. Suitable text: "Billing wasn't linked. Try again, or ask someone with the Admin or Billing role to approve."